**Dependency record: `ClaudeForFoundationModels`**

**Purpose.** Our Swift app uses Claude for Foundation Models to reach Claude through Apple's Foundation Models framework. The package is added in `Package.swift`:

```swift
dependencies: [
  .package(url: "https://github.com/anthropics/ClaudeForFoundationModels.git", from: "0.1.0")
]
```

**Status.** The package is a beta built on the server-side language model API from the OS 27 betas. It needs iOS 27, macOS 27, visionOS 27 or watchOS 27 (beta) and Xcode 27 (beta), and its APIs may change before general availability.

**What we depend on.** Publicly, the package exposes its conformance as a Foundation Models provider and the configuration types that lead to it: `ClaudeLanguageModel`, `ClaudeModel`, `AuthMode` and `ClaudeServerTool`. A typical setup chooses a model, sets a credential and enables server-side tools, which run on Anthropic's infrastructure:

```swift
let model = ClaudeLanguageModel(
  name: .sonnet5,
  auth: .appAttest(clientID: "clid_..."),
  serverTools: [.webSearch(maxUses: 5)]
)
let session = LanguageModelSession(model: model)
```

From there, requests go through Apple's `LanguageModelSession`. The `.appAttest` mode requires a registered app, the App Attest entitlement and a physical device.

**License.** Anthropic PBC holds the copyright, dated 2026, and distributes the package under the Apache 2.0 license.

**Reporting problems.** Feedback and bug reports go to the issue tracker of the `anthropics/ClaudeForFoundationModels` repository, and the maintainers welcome them. Triage and fixes happen on a best-effort basis, so our release plans should not assume that a reported bug will be resolved by a particular date.